**Q: I came across something called `/build-zoom-meeting-sdk-app` in a Claude plugin. What is it for?**

`build-zoom-meeting-sdk-app` is a reference skill for the Zoom Meeting SDK. It belongs to the partner-built Zoom plugin in Anthropic's GitHub repository anthropics/knowledge-work-plugins, a Claude plugin for planning, building and debugging Zoom integrations. The skill file is `partner-built/zoom-plugin/skills/meeting-sdk/SKILL.md`, and the slash form is `/build-zoom-meeting-sdk-app`.

By its own description, the skill is used after routing to a meeting-embed workflow. It applies when you are implementing real Zoom meeting joins, dealing with platform-specific SDK behavior, building auth and join flows, sorting out waiting room issues, or working on meeting bot patterns.